SEP-2076 is a Model Context Protocol (MCP) proposal that treats Agent Skills as a first-class primitive. SEP-2640, the Skills Extension created on 2026-04-23, cites it as the alternative approach. SEP-2640 takes a different route and serves skills over the existing Resources primitive: each file in a skill directory, which contains at least a `SKILL.md`, is exposed as an MCP resource, conventionally under the `skill://` URI scheme.